**Q: What files do I end up with after running `/claim-chart` from Anthropic's litigation-legal plugin, and what does it tell me at the end?**

The skill writes the chart as markdown, as CSV, and as Excel or Sheets according to your preference. The CSV output consists of the values plus a `_sources` companion file. Every output carries the work-product header. The run closes with a summary readout that covers the claim(s), the target(s), the jurisdiction, the phase, element counts by state, the gap list, and the file paths. That readout also includes a reminder that every cell is a lead.